An illustrator announces new prints on social media, and followers often say they missed the post. He would like to reach interested buyers by email when something new lands in his Big Cartel shop, but he has never built a mailing list.

For this, the BigCartel Sales & CRO Skills - Automations.app plugin in the Claude marketplace includes a skill named `grow-big-cartel-email-signups`. It helps grow an opted-in email list, one made up of people who chose to subscribe. The listing says the skill works with optional inline or popup forms, launch alerts, consent and welcome drafts. Launch alerts address his missed-announcement problem, and welcome drafts give him text for new subscribers. The skill also covers Poptin installation planning, but only when the merchant chooses it, so the illustrator decides whether Poptin is part of his setup.